Confidentiality of the Enterprise Frontier Safeguards (EFS) eligibility list comes from the platform's Agreement with Anthropic, and it sets two limits. The first is on purpose: the list is used only to check whether a customer is eligible. The second is on audience: the list is shared only within the platform's organization, and there only with the people who need to see it to do the eligibility check.